**After I add our forward proxy's CA to `tunnel-gateway`, will my new image still pass Anthropic's signature check?**

No. An MCP tunnel image that you build for Claude Enterprise with a forward proxy's certificate authority (CA) carries no signature from Anthropic. The cosign check covers only the published artifacts, so its place is before your build: verify the release, keep the digests, and build your `tunnel-gateway` or `tunnel-client` image on top of the verified digest.

Building your own image also moves maintenance to you. You are responsible for keeping each image that you build current.